Contracts stored anywhere other than the local filesystem of the machine running the documents server cannot currently be read by the contracts skill of the Claude for Healthcare plugin. MCP connectors and other ways of reaching data are listed as planned in its README. For now the design serves one user on one machine, which is the single-user, local-only scope of Anthropic's Contract Reasoning skill.